**Q: I've edited my agent's definition in the Eval-Driven Agent Development workshop. How do I push the change?**

Pipe the YAML file into the `update` command of the `ant` CLI. For the workshop's Claude Managed Agent, defined in `resources/agent.yaml`, the command is:

```
ant beta:agents update < ./resources/agent.yaml
```

The response contains a new version number. The workshop's CLAUDE.md, in anthropics/cwc-workshops, says to bump the `version` key in the YAML file to that number afterwards, as in this change from 1 to 2:

```diff
  id: agent_abc123...
- version: 1
+ version: 2
  name: workshop-pptx-01-polish
```

The `id` line stays as it is. CLAUDE.md gives piping the file into `update` as the procedure for updating any resource.